**US-only inference for Claude Science**

US-only inference is a control available on usage-based Enterprise plans. It runs model inference for Claude Science requests in the United States, in the same way it does for the organization's other Claude apps. It is one of the organization controls that apply to the Claude Science desktop app, whose standalone Enterprise access ended on January 8, 2027 (December 16, 2026 for other plans); Claude Science is now in Claude.